**We only want spending caps on some Claude Managed Agents sessions, and we often don't know which ones until the work is underway. Can we decide later?**

Only in one direction. A session's `budget`, its hard dollar cap on spend, has to be present in the create request if the session is ever going to have one. A session that started with no budget cannot have one added.

A budget that was set at creation is flexible, though: it can be changed afterward, or removed entirely. For your situation, that suggests reversing the decision. Pass `budget` on every session that might need a cap, then change it or remove it once you know more about the job. Think before removing one, since a budget can only be changed or removed and never added.